Setup instructions shared by Mac, Linux and WSL (Windows Subsystem for Linux) users can rely on one install line for the Claude API's terminal client, since the script covers all three:

```bash
curl -fsSL https://platform.claude.com/install/ant.sh | sh
```

Mac users on the team who prefer Homebrew have an alternative in `brew install anthropics/tap/ant`. Both end with the `ant` CLI on the machine.